**`cat /workspace/hello.txt` and `cat ~/workspace/hello.txt`**

These commands, run on the worker host, finish the test that a Claude Managed Agents (beta) self-hosted sandbox executes tools on your machine. First ask the agent to write the output of `uname -a` to `hello.txt` in its working directory. For an `ant` worker started with `--workdir /workspace` on Linux or `--workdir ~/workspace` on macOS, read it back:

```bash
cat /workspace/hello.txt     # Linux
cat ~/workspace/hello.txt    # macOS
```

A file that describes the host's kernel shows that the tool calls ran there. With your own worker on Claude Models on Google Cloud (Anthropic managed), check that worker's working directory.